**If the pushed authorization request errors out, can't I send the user onward anyway and let the approval page show the problem?**

Don't. In the approval flow for Linked billing (beta on Claude Platform), where a customer approves your OAuth app so that you can bill Claude API requests to their organization, the pushed authorization request is the step that the flow starts from. When it fails, your app must not redirect the customer's browser.

Make the redirect conditional on that request succeeding: check the result first, and stop on a failure. The same rule holds whether the customer is linking for the first time or approving again.